Clarity AI is a plugin listed in the Claude marketplace under the description "Simulate fund classifications under proposed SFDR 2.0." SFDR 2.0 is a framework proposed by the European Commission. With the plugin added to Claude, a user can assess how investment funds may be classified under that proposed framework without leaving Claude. The results are simulations, and they indicate how a fund may be classified.